**Q: Someone told me Nevis uses Claude for running its own company too, not only in the product it sells to advisors. True?**

That's correct. Nevis, an AI platform for wealth management, uses Claude Code for rapid code generation, refactoring and first-pass reviews of pull requests (PRs). Claude models also power its internal meeting intelligence, product spec drafting and customer call preparation. They run RAG-based search as well, where RAG (retrieval-augmented generation) means retrieving relevant material for the model to answer from; at Nevis that search covers documentation and customer call notes. The access reaches beyond engineers. Through quasi-no-code tools like n8n, Nevis gives its operations team the same Claude APIs that its developers use.